Sam's adoption dashboard at a software startup counts logins by how people authenticated, and the import job crashes on older records because a key is missing.

The records come from the Claude Compliance API feed, `GET /v1/compliance/activities`, where `sso_login_succeeded` logs a successful single sign-on. Its `auth_method` field gives the method the user used to authenticate and takes the value "sso" or "unspecified". The field is optional and nullable, and it may be absent on activities recorded before it was introduced, which accounts for the crash.

A Python import should read it defensively:

```python
method = activity.get("auth_method")  # "sso", "unspecified" or None
label = method if method is not None else "not recorded"
```

With `.get`, both a missing key and a `null` value become `None`, and Sam's older sign-ins load under their own label.